**If I install the Thuztra plugin, that's everything I need to run backtests from Claude Code, right?**

No. The Thuztra plugin for Claude Code is a skill only, and its Claude marketplace listing says the workflow needs the Thuztra app as well. The plugin's role is to teach Claude Code how to use that desktop app: checking data, scanning for look-ahead, backtesting Python strategies through Thuztra and reading its curve-fit verdict honestly. Because those steps rely on the app, installing the skill without it leaves the workflow incomplete. You would need the separate Thuztra desktop app, which runs on Mac, Windows or Linux.